The Control Plane plugin on the Claude marketplace puts planning ahead of coding for certain apps. Its listing states that when an app keeps records, files, or sign-ins, the plugin works out the database, the storage, and the sign-in together with the user, and it does this before writing any code.